Once an idea has clicked through hands-on dragging, there may still be parts a learner has not noticed they are missing. Putting the idea into words often brings the next such gap to light. For that reason, someone who has used an interactive visual in a Claude.ai chat, for instance to see how an outlier pulls a regression line, can ask Claude to write up what they now understand.